The Claude Tag usage page, at `claude.ai/admin-settings/usage/claude-tag`, holds three related things for organizations that use Claude in Slack channels. It is where an admin sets the organization's monthly spend limit, which caps how much of the usage balance Claude Tag can use. It also carries the per-channel spend limits and the breakdown of spend by channel. Some accounts are redirected to personal usage settings instead: a trial organization without usage billing enabled, a single-seat Team plan, or an admin whose role can't view billing. Organizations with a hybrid desktop deployment land on personal settings, and those billed through a reseller don't have the page.